**Changing `model` or `speed` between cached requests**

A Claude Messages API request that uses a different `model` from the previous request gets a specific explanation in cache diagnostics, which report why the prompt cache could not fully reuse a prefix. A request that keeps the same model and alters only `speed` receives the same explanation. In both cases `diagnostics.cache_miss_reason` holds a `CacheMissModelChanged` object with `type: "model_changed"`.